How much is the meeting-notes feature consuming, and what does it cost? A product manager at a video-conferencing company asks this often enough that a developer decides to build a small dashboard that pulls the numbers automatically from Claude Platform on AWS.

The Usage and Cost Analytics API fits the job, and two IAM actions authorize it. `ListAccountUsage` covers `GET /v1/organizations/analytics/usage`, and `ListAccountCost` covers `GET /v1/organizations/analytics/cost`. The dashboard shows both kinds of figure, so its role needs both:

```json
{
  "Effect": "Allow",
  "Action": [
    "aws-external-anthropic:ListAccountUsage",
    "aws-external-anthropic:ListAccountCost"
  ],
  "Resource": "*"
}
```

The two actions are account-scoped. Putting the ARN of the meeting-notes workspace in `Resource` has no effect on them, so the developer keeps `"*"` even though the manager cares about one feature.